Viktor runs the Java backend for an online bicycle shop, where Claude drafts product descriptions. The owner wants to move from claude-sonnet-4-6 to claude-sonnet-5, and Viktor cannot find the newer model in the SDK his project builds against, version 2.45.0.

He is exactly one release behind. Version 2.46.0 of the Anthropic Java SDK, published on 2026-06-30, added support for claude-sonnet-5. Updating the dependency to 2.46.0 or later brings that support into his project.

Two releases share the date 2026-06-30, so the version number is what to check. Version 2.46.0 is the one that added claude-sonnet-5, while 2.47.0 added Managed Agents capabilities such as event delta streaming and agent overrides. For comparison, his current model, claude-sonnet-4-6, entered the Java SDK in version 2.15.0 on 2026-02-19.